**Q: I've worked with plenty of integrations and want exact names. What tools does the Livestorm plugin for Claude list for events and sessions?**

The Livestorm listing in the Claude marketplace names eight, all with the prefix `livestorm_`. Four concern events and four concern sessions:

```
livestorm_create_event
livestorm_get_event
livestorm_list_events
livestorm_delete_event
livestorm_create_event_session
livestorm_get_session
livestorm_list_event_sessions
livestorm_delete_session
```

Both groups have a create, get, list and delete tool, but the session names are not uniform. The create and list tools include "event" in the name (`livestorm_create_event_session`, `livestorm_list_event_sessions`), whereas the get and delete tools do not (`livestorm_get_session`, `livestorm_delete_session`).